Silently aging out is the single most common way a request for quotation (RFQ) ends up in the unbid book, according to a skill in Anthropic's Claude for Manufacturing plugin, which describes reducing that number as its reason for existing. It therefore makes one part of its workflow mandatory: folding customer answers back into the inquiry and surfacing unanswered inquiries as stale. That part is step 7, and the skill is `customer-inquiry-intake`.